A machining supervisor has two concerns about the folder he shared. One old quote promised a very tight dimension that the shop rarely holds, and a procedure in there disagrees with what he just said aloud.

Two guardrails in the Claude for Manufacturing plugin's `onboarding` skill apply. The first tells Claude to take no vocabulary or capability from a single document: one quote that says "tolerance ±0.0005" is not a demonstrated capability. Claude needs two consistent sources, or it must ask.

The second says that a file which contradicts the user loses, and is named. The supervisor's own answer is the one recorded. Claude is to state the contradiction once, with the file identified, so that a stale document gets found.